Several refinements without correct results are a signal to keep an analytical task away from AI. Results that match what you already knew signal the opposite: the tested approach is ready to be used with confidence on fresh data. Either finding settles the question of whether to hand the task to Claude or another AI. These are the two possible outcomes of the delegation diligence loop, the method of testing AI on past work that Claude Academy covers in Claude 101.